**Four tools with the `snowstorm_` prefix**

Four tools that Claude can call for SNOMED CT work carry names beginning with `snowstorm_`. Two have `list` in their names, `snowstorm_list_codesystems` and `snowstorm_list_versions`, and the remaining pair are `snowstorm_search_concepts` and `snowstorm_get_concept_native`. They belong to a connector that proxies requests to a configured Snowstorm instance and is built by SNOMED International: the SNOMED CT Terminology connector.